**Giving an AI agent memory it can search by meaning**

An AI agent that needs to keep information and find it again later requires somewhere to store it, a way to retrieve it, and search that matches on meaning. Those three capabilities, built over vector embeddings, are what GoodMem offers as memory infrastructure. Embedders, spaces and memories are managed through natural language by way of its MCP tools and Python SDK. GoodMem appears as a plugin in the Claude plugin marketplace.